build-gen-template is a skill in the Propper e-signature plugin for Claude. It takes a document that gets rewritten for every customer and turns it into a reusable template. To do so, it finds the values that change between copies, replaces them with merge fields (placeholders for those changing values), and declares the data behind them.